**Q: Before I trust a number like the one in the tax-season-organizer quarterly example, I'd like to know what it takes for granted and what it skips. Is that spelled out?**

It is. The example summary in the tax-season-organizer skill, part of Anthropic's Small Business plugin, ends with a list headed "Assumptions — review with your accountant".

Three items are assumed: the 22% federal bracket (the effective rate may differ), the sole proprietor business structure, and the Q1 × 4 annualization, in which first-quarter profit is multiplied by four even though income may be seasonal. The list also states what is left out. State taxes are not included, and retirement contributions, home office and vehicle are not applied. The QBI (qualified business income) deduction is likewise not applied.